# Two modes of Claude Desktop in one OS account

Claude Desktop on third-party (3P) keeps its application data in a directory of its own. Standard Claude Desktop is the mode in which users sign in to claude.ai. A person can move between the two without leaving their OS user account, unless an administrator has restricted the device to a single deployment mode. The behavior below applies to devices where the migration to Claude Enterprise is not turned on.

**Conversations.** Chats, tasks, projects, and memory in the 3P application-data directory stay out of standard Claude Desktop, which doesn't show, import, or upload them. The standard mode still touches that directory in two ways. It reads and writes some settings files there, including the one that records the user's choice of mode. It also reads the Code session records in `claude-code-sessions/`, which keeps it from listing those sessions or deleting their folders.

**Connectors.** The connectors, plugins, and extensions that a user added outside **Code** in 3P mode are not loaded by standard Claude Desktop. Of the organization's `managedMcpServers` entries, the standard mode loads one kind only: a built-in Microsoft 365 connector set in the device's managed profile.

**Connector sign-ins.** Where the device is configured by MDM, a local file, or a bootstrap server, a change of mode neither removes nor revokes connector sign-ins made outside **Code**. They sit unused while the standard mode runs, and Claude Desktop on 3P picks them up again after the user switches back.